**Multiple `tool_use` blocks in one Claude API response**

A `tool_use` block is the content block in which Claude asks an application to run a tool, and with traditional tool calling a single response can hold several. In the baseline run of the Claude Cookbook's Programmatic Tool Calling tutorial (November 24, 2025), claude-sonnet-4-6 returned 9 content blocks: one text block, then eight `get_expenses` calls. The Python agent, using the Anthropic SDK's beta Messages endpoint with `advanced-tool-use-2025-11-20`, therefore loops over all content. Here `tool_functions` maps tool names to Python functions:

```python
from anthropic.types import ToolUseBlock
from anthropic.types.beta import BetaToolUseBlock

for block in response.content:
    if isinstance(block, (BetaToolUseBlock, ToolUseBlock)):
        result = tool_functions[block.name](**block.input)
```